**What exactly do I put in Claude Code's `attributionProject` setting?**

*The Project name? The whole link? One of our Projects has a `chan_` thing in its URL, which confuses me more.*

Take the value from the claude.ai Project's address. If it has the form `https://claude.ai/project/<uuid>`, use the UUID. For `https://claude.ai/project/4b1d7e2a-9c3f-4e8a-b6d1-2f5a7c9e0b13`, adding this to `~/.claude/settings.json` makes it the default for your own sessions:

```json
{
  "attributionProject": "4b1d7e2a-9c3f-4e8a-b6d1-2f5a7c9e0b13"
}
```

When the part after `/project/` begins with `chan_`, copy that ID and stop at a question mark if there is one. Those IDs need Claude Code v2.1.318 or later, while the key itself needs v2.1.305 or later. Usage reporting by Project also requires a Claude Enterprise plan and eligibility for Project tags.